The review-reputation skill in Anthropic's Small Business plugin searches email in the window for complaint and praise language, using a deliberately wide seed list:

```
refund  cancel  unhappy  issue  problem  disappointed  frustrated  broken
late  slow  wrong  missing  never again  took forever  thank you  lifesaver
recommend  great job
```

From each thread it pulls the subject line and one or two sentences in the customer's own words, enough to quote verbatim later. The skill reasons that over-inclusion is cheap because theme extraction filters the noise, whereas a narrow keyword list silently loses whole themes, and that customers rarely write "disappointed."